An IT administrator named Tomasz keeps an Admin API key for his organization's housekeeping scripts. He added a step that looks up one of the organization's trusted identity providers through the Claude API, reusing that same key, and the step does not work.

The credential is the problem. The beta Get Federation Issuer endpoint, `GET /v1/organizations/federation_issuers/{federation_issuer_id}`, does not accept Admin API keys. It requires an OAuth access token that carries the `org:admin` scope. A federation issuer, the record this endpoint returns, is an external OIDC identity provider registered with the organization.

Tomasz can obtain a suitable token by signing in with the right scope:

```bash
ant auth login --scope org:admin
```

A workload identity federation rule is the other source of such a token. He then sends the token in the `Authorization: Bearer` header in place of the Admin API key.